**Q: My uploader sends filenames like `reports/q3/summary.pdf` so I can keep my folder structure in the Claude API. Will that path be stored? And what happens if my HTTP client sends no name at all?**

The folders won't survive. When you upload through `POST /v1/files` (the Upload File method in the beta Files API), only the last path component of the form part's `filename` is retained, so `reports/q3/summary.pdf` ends up as `summary.pdf`.

If the `filename` is missing or empty, the API substitutes `unnamed`, followed by the extension matching the file's stored `mime_type` when that is known. The `filename` field in the upload response lets you check which name was recorded.